**Q: What should my Python client do when the MCP server rejects one tool call out of several? Abort the query?**

Keep going. In the Model Context Protocol (MCP) Python client tutorial, an `MCPError` raised by `call_tool` is turned into a failed `tool_result` for that one call, and the loop moves on to the next call. Every `tool_use` block, meaning each tool request from Claude, still needs a matching result in the Messages API conversation.

```python
try:
    result = await self.client.call_tool(tool_use.name, tool_use.input)
except MCPError as error:
    final_text.append(f"[{tool_use.name} failed: {error}]")
    tool_results.append(
        {
            "type": "tool_result",
            "tool_use_id": tool_use.id,
            "content": f"Tool call {tool_use.name} failed: {error}",
            "is_error": True,
        }
    )
    continue
```

The `content` string tells Claude which tool failed and why, `"is_error": True` marks the failure, and `final_text` records a note for the user.